# Design Note: A Python MCP Server with Swift and C# Clients

**Goal.** An inventory team wants to publish its data through the Model Context Protocol (MCP). The back-end code is in Python. Two applications will consume it, one written in Swift and one in C#.

**Server.** The MCP server will use the official Python SDK. The design calls for tools, resources, and prompts, the three things an MCP server exposes. All official MCP SDKs support creating servers that expose these three, so Python covers the requirement.

**Clients.** An MCP client is the application side that connects to a server. The Swift and C# applications will each use the official SDK for their own language. Mixing languages is workable because every official SDK supports building clients that can connect to any MCP server. Neither application has to embed Python to reach the inventory server.

**Transport.** A transport protocol is the means by which client and server communicate. Developers will run the server locally while testing, and the deployed applications will reach it remotely. All official SDKs support both local and remote transport protocols, so the same three SDKs serve both settings.

**Tier check.** Official SDKs are classified into tiers. In the 2026-07-28 MCP documentation, Tier 1 consists of TypeScript, Python, C#, Go, Rust, Ruby and Swift, so all three chosen SDKs are Tier 1.

**Open item.** The SDKs adopt new protocol revisions on their own schedules. Before implementation, the team will read the documentation of the Python, Swift and C# SDKs and note the revisions each supports.